`CreateInference` and `CountTokens` make up the inference group of AWS IAM actions on Claude Platform on AWS, both under the prefix `aws-external-anthropic`. `CreateInference` authorizes `POST /v1/messages`, and `CountTokens` authorizes `POST /v1/messages/count_tokens`. An application limited to sending messages and counting tokens calls those two routes with those two actions. Each action also covers requests that include the `anthropic-beta` header, so beta variants of the routes have no action of their own.